**Q: Claude dropped one of its todos midway through a run, but my Python Agent SDK dashboard still lists it. I was waiting for some kind of delete tool call. How does removal work?**

Removal comes through `TaskUpdate`: Claude deletes a todo it no longer needs by setting `status` to `"deleted"`. Handle that case first by popping the task and redrawing. For other updates, overwrite `status` and `activeForm` when they're present, and ignore IDs you never recorded:

```python
if block.input.get("status") == "deleted":
    self.tasks.pop(task_id, None)
    self.display_progress()
    return
task = self.tasks.get(task_id)
if not task:
    return
if block.input.get("status"):
    task["status"] = block.input["status"]
active = block.input.get("activeForm") or block.input.get("active_form")
if active:
    task["activeForm"] = active
self.display_progress()
```

`self.tasks` is your dict keyed by task ID, `task_id` comes from the call's input, and `display_progress` is your redraw method.